# Worked Example: Scopes for Registration Questions in Zoom Events

A developer is building an admin tool that edits registration questions in three places: on a Zoom event, on a ticket type, and on a VOD channel, which is an on-demand video channel. The tool needs classic OAuth scopes, the named permissions associated with Zoom's APIs. The developer consults `skills/oauth/references/classic-scopes.md`, a reference file in the partner-built Zoom plugin in Anthropic's GitHub repository anthropics/knowledge-work-plugins. It lists each classic scope with its APIs and cites https://developers.zoom.us/docs/integrations/oauth-scopes/ as its origin.

**Event and ticket type questions.** Both APIs turn up under one scope. `zoom_events_ticket_types:write:admin` ("View and manage event ticket types") lists Update registration questions for an event and Update registration questions for ticket type. The same scope is also associated with creating an event ticket type, updating a ticket type for an event and deleting a ticket type.

**VOD channel questions.** These belong to a separate family. The API update VOD channel registration questions is under `zoom_events_vod_registration:write:admin` and the plain `zoom_events_vod_registration:write`, next to VOD channel registration.

**Showing current VOD questions.** To display the existing questions before an edit, the tool calls Get VOD Registration Questions. That API and List VOD Registration are associated with `zoom_events_vod_registration:read` and `zoom_events_vod_registration:read:admin`.

**A later addition.** If the tool also has to fetch the channel's registration report, another family applies. Get VOD channel registration report is the sole API of `zoom_events_vod_reports:read:admin` and of `zoom_events_vod_reports:read`.

The admin variants chosen so far are:

```
zoom_events_ticket_types:write:admin
zoom_events_vod_registration:write:admin
zoom_events_vod_registration:read:admin
zoom_events_vod_reports:read:admin
```